**Someone archived the environment our weekly agent uses. What will the failed trigger look like?**

The deployment run, which Claude Managed Agents (beta, `managed-agents-2026-04-01`) writes for every trigger attempt, reports `error.type` as `environment_archived_error`. The rest of the record gives the context: `trigger_context` shows what triggered it and the scheduled time, `agent` gives the agent's ID and version, `deployment_id` names the deployment, and `created_at` timestamps the record.

```json
{
  "type": "deployment_run",
  "id": "drun_01abc124",
  "deployment_id": "depl_01xyz",
  "trigger_context": { "type": "schedule", "scheduled_at": "2026-05-09T00:00:00Z" },
  "session_id": null,
  "error": { "type": "environment_archived_error", "message": "environment `env_01abc` is archived" },
  "agent": { "type": "agent", "id": "agent_01ghi789", "version": 3 },
  "created_at": "2026-05-09T00:00:01Z"
}
```

`session_id` is `null` because session creation was rejected.